**Q: Tournament Bracket Maker for Claude only does straight knockout, right? No groups?**

That's mistaken. The Tournament Bracket Maker plugin, listed in the Claude marketplace, offers two formats. One is a plain knockout bracket, also called an elimination draw. The other puts a group stage in front of the knockout and includes tables for that stage. The listing's wording is "a knockout, or a group stage with tables before it." An organizer who wants teams to play in groups first and then move on to elimination rounds can get that layout from the plugin, and either format comes as a bracket to print.